**Linux, Claude Desktop on 3P. Which file and syntax for pinning a proxy?**

Add `egressProxyUrl` alongside your other settings in `/etc/claude-desktop/managed-settings.json`:

```json
{
  "egressProxyUrl": "http://proxy.example.com:8080"
}
```

A local configuration file on any platform takes the same JSON. Quit and reopen Claude Desktop afterward, since it reads the key once at launch, and make sure that the device runs Claude Desktop 1.44121.1 or later, because earlier releases ignore the key.

On Linux the pinned proxy covers the app and the agent (the Claude Code engine that runs sessions). The sandboxed shell, where the agent's task commands execute, receives the proxy variables on macOS and Windows only.